**What an internal 8D keeps inside the plant: the root-cause-capa redaction categories**

Anthropic's Claude for Manufacturing plugin, published in the anthropics/claude-plugins-official GitHub repository, includes a skill named root-cause-capa. One of its reference files, redaction.md, covers turning an internal 8D into a pack for the customer. An 8D here is the problem report, divided into numbered parts such as D2, D3 and D4, that records a finding, its containment, its root cause and the actions taken. The file treats the internal 8D and the customer version as two different documents, and it requires the difference between them to be visible and approved, never applied quietly.

Six categories of internal content must not reach the customer: cost, other customers, internal process detail, supplier identity, personnel and other findings. The last category means unrelated NCRs (nonconformance reports) that surfaced during the history search.

Two of the categories are about the plant's own numbers. Cost takes in scrap value, rework hours, internal rates and the financial impact of the escape. Internal process detail takes in machine capability, cycle times, yields, and supplier pricing and terms. A supplier's prices therefore fall under process detail, while the supplier's name has a category of its own.

Two more categories protect outside parties. If the evidence mentions any other customer's name, part, program or order, that reference comes out. Supplier identity comes out as well, since the skill describes it as often commercially sensitive and sometimes contractually protected. The personnel category covers operator and technician names.